How long a run took and how many tools it used both appear in the grading output of Anthropic's skill-creator plugin, drawn from two other files. Wall clock durations, given as `executor_duration_seconds`, `grader_duration_seconds` and `total_duration_seconds`, are taken from `timing.json`. Tool usage and output size are taken from the executor agent's `metrics.json`. In `grading.json`, the durations sit under `timing` and the usage figures under `execution_metrics`.